The Claude Code webinar series from Anthropic draws its content from the people who build Claude Code. Attendees walk through workflows that the Claude Code team actually uses. They also hear about new releases from the people who shipped those releases, and they get direct answers to the questions they bring.